Meeting notes that matter today and are useless by the weekend can be uploaded for Claude with a built-in end date. Past that point, any Messages API request pointing at the file fails, so the lifetime has to cover all planned requests. The end date does not guarantee deletion; check the File expiration documentation before basing data handling on it. The Files API option is `expires_in_seconds`, set here to one day in TypeScript (SDK 0.119.0 or later):

```typescript
import Anthropic, { toFile } from "@anthropic-ai/sdk";
import fs from "fs";

const client = new Anthropic();

const notes = await client.files.upload({
  file: await toFile(fs.createReadStream("notes.pdf"), undefined, {
    type: "application/pdf",
  }),
  expires_in_seconds: 86400,
});
```